**Retry always, continue only when allowed**

A bug report on a speechwriting app says that some refused drafts never reach the backup model. The cause is indentation: the retry sits inside the check for whether the partial text can be reused.

With fallback credit (Messages API beta), the Python pattern makes only the extra message conditional. Here `send` wraps `client.beta.messages.create` with `betas=["fallback-credit-2026-07-01"]` and `fallback_credit_token=token or anthropic.omit`. The `continuation` function returns the refused content as one assistant message, with `tool_use` blocks removed and trailing whitespace trimmed.

```python
response = send("claude-opus-5-5", messages)
details = response.stop_details
if details and details.type == "refusal":
    token = details.fallback_credit_token
    if details.fallback_has_prefill_claim:
        messages = [*messages, continuation(response.content)]
    response = send("claude-opus-4-8", messages, token)
```

When the flag is true, the partial draft is appended so that `claude-opus-4-8` continues it. Otherwise `messages` stays unchanged. The retry with the token goes out in both cases, within 5 minutes.